A commercial customer that wants to use Claude through a HIPAA-ready service has several to consider, including Claude Enterprise plans, Anthropic's first-party API, and Claude in Microsoft Foundry. Using one of them means meeting certain configuration requirements and accepting that the available features and integrations are limited. The agreement Anthropic provides to cover these HIPAA-ready services is its Business Associate Agreement, usually shortened to BAA.